**Returning to a Claude Code worktree you made earlier**

To get back into an isolated working directory from an earlier Claude Code session, start Claude with the same name you gave it the first time. Claude Code sees that the git worktree (a separate checkout on its own branch) already exists and opens it, so no duplicate is created. Two error messages can interrupt this, one containing `belongs to a different repository` and the other containing `is a leftover worktree`, and in either case Claude Code stops. The option that carries the name is `--worktree`:

```bash
claude -w feature-auth
```

Here `-w` is the flag's short spelling.